**Q: My agent has web tools and an MCP server, and the claude-quickstarts `openshell-policy/` dispatcher won't serve its sessions. Why?**

Web tools, MCP servers and sub-agents reach the network outside the OpenShell sandbox, and the ceiling, the demo's signed policy boundary, does not govern those routes. The dispatcher therefore refuses and logs `this session's agent reaches the network outside its sandbox: ...`. You can turn those features off on the agent or, if you accept that exposure, set `profiles.<name>.outside_routes: true`. A different refusal, `profile ... does not list agent agent_...`, means `profiles.<name>.agents` is set and your agent is absent from it. Add the agent's id, or send its sessions to another environment.